Instagram Posts Skills - Automations.app is a plugin listed in the Claude marketplace on claude.com. It bundles 12 Instagram Posts Agent Skills. According to its listing, the skills cover static feed post briefs, single-image design, carousel storyboards, captions, educational and product posts, offers, social proof, brand voice, accessibility, and approval-ready publishing handoffs. Skills in the plugin include instagram-caption-cta, instagram-carousel-storyboard and instagram-feed-accessibility.